# Questions and answers on the claude-cookbooks summarization evaluation files

These questions concern the `evaluation` directory of the summarization guide in Anthropic's claude-cookbooks repository, which uses the Promptfoo evaluation tool.

**Do I have to create a Promptfoo configuration first?**
No. An initialized `promptfooconfig.yaml` is already in the directory, so the command `npx promptfoo@latest init` is not needed for this example.

**What does that existing file define?**
It is the heart of the evaluation setup and has four sections, covering prompts, providers, tests and output.

**Which of those sections controls where results end up?**
The output section does. It specifies both the format and the location of evaluation results, and Promptfoo supports various output formats.

**What does BLEU stand for, and where is it implemented?**
BLEU is short for Bilingual Evaluation Understudy. The script `bleu_eval.py` implements the score, which measures how similar machine-generated text is to reference texts.

**Does the suite assess qualities other than similarity to a reference?**
Yes. The script `llm_eval.py` contains custom evaluation metrics that rely on language models to assess various aspects of generated text. Coherence, relevance and factual accuracy are the examples named for it.

**How do those two scripts differ?**
With `bleu_eval.py`, the generated text is set against reference texts and scored for similarity. With `llm_eval.py`, language models are used to judge properties of the generated text.